**The `display` setting on Claude 4.7 and later models**

`display` controls whether thinking text comes back in a Claude API response. On Claude 4.7 and later models, such as Claude Opus 5.6, the thinking text is empty by default and stays empty until `display` is set to `"summarized"`. Any application that shows thinking text to its users has to set this value when a move from extended thinking to adaptive thinking also brings it to one of these models.